Prompt caching changes how many examples are practical in a Claude prompt. Developers often include only one or two, but with caching, which lets the API resume from a stored prefix, they can get even better performance from 20+ diverse examples of high-quality answers. Extensive lists of instructions and procedures can go into the cached prompt as well, working together with the examples to fine-tune Claude's responses.